**`AsyncStreamResponse` (Anthropic Java SDK)**

`com.anthropic.core.http.AsyncStreamResponse` is what `createStreaming` returns on an asynchronous client of the Anthropic Java SDK for the Claude API. You consume it through `subscribe()`, passing a lambda that receives each chunk of the response as a `RawMessageStreamEvent`. Below, `client` is a synchronous `AnthropicClient` switched to asynchronous execution with `async()`, `params` is a `MessageCreateParams`, and `IO.println` is JDK 25's output method.

```java
client.async().messages().createStreaming(params).subscribe(chunk -> IO.println(chunk));
```